**`claude daemon status` and recovery from an early background service exit**

`claude daemon status` is the Claude Code shell command that shows whether a background service, the process hosting background sessions, is running right now:

```text
claude daemon status
```

Claude Code points you to it in the error `background service exited before it became reachable`. To recover from that error, read the line the message quotes from the service, if there is one, and fix what it names. Then open the session or dispatch again, because the next attempt launches the service afresh.